**Q: Once my agent edits something in a memory store, is that edit safe no matter what happens next? I'm running self-hosted Claude Managed Agents.**

A: Not until the sandbox has saved it. Unsaved changes to memory stores are lost in two situations. The first is deleting the session. You can guard against this one by archiving the session first, which gives the sandbox time to save the changes, and deleting it afterward. The second is the 1-hour limit on Kubernetes and Docker Compose, where a sandbox stops after about 1 hour, even in the middle of a turn. The turn continues in a new sandbox that keeps the files in `/workspace`, but unsaved memory store changes don't carry over. No setting changes that limit.